The tenant-scope rules of Anthropic's Small Business plugin were written to prevent one named failure involving the `grant-rfp-writer` skill. In that scenario the skill has no opportunity-feed connector and falls back to Google Drive, but the Drive attached to the session belongs to a different company. The skill then reads that other tenant's confidential project notes and treats them as the owner's past performance. The rules give the reason the mistake is possible: "Nothing in the connector says whose Drive it is."